**Q: I have a pile of raw user-interview transcripts. Does Anthropic have a walkthrough for getting findings out of them with Claude?**

Yes. Claude Academy has a use case called "Synthesize user interviews into findings," filed under Design and built for Claude Cowork. It is listed at about 10 minutes. You begin with the raw transcripts from a study and finish with a research findings doc in which the observations are grouped into themes, each backed by participant quotes. The walkthrough covers setup (an optional plugin, connectors to your tools and a working folder), a prompt to copy, and ways to repeat the work as new interviews arrive, such as a custom skill, a shared artifact and a scheduled task.